A front-end developer does all his Claude Code work inside VS Code. He watched a colleague scan a QR code from a terminal to continue on her phone, and he wants something similar in his editor.

The Claude Code VS Code extension supports Remote Control on Pro, Max, Ultra, Team, and Enterprise plans. He types `/remote-control` or `/rc` in the prompt box:

```text
/remote-control
```

While it is on, a **Remote Control** indicator appears in the prompt box footer. Once the session connects, clicking the indicator goes directly to the session, which also appears in the list at claude.ai/code. Claude Code posts the session URL in the conversation too. Running `/remote-control` again disconnects.

Unlike the CLI, the VS Code command displays no QR code and accepts no name argument. The title is derived from the conversation history or first prompt.